**How does my program know when a computer use task is over?**

*I'm looking for a "done" action among the toolset's members and can't work out what to break on.*

Break on the absence of tool requests. An agent loop for Claude's computer use tool (the code that keeps sending action results back to the Claude API) ends in one of two ways. In the first, Claude responds without requesting any tool, which signals that the task is complete. In the second, the loop hits the maximum number of iterations you gave it and stops whether or not the work is finished. Keep that second exit in place: it guards against a loop that never terminates, which could produce API costs you didn't expect. Anthropic's simplified Python example expresses the cap as `max_iterations: int = 10`.